**`tool_choice`: two types that force a call and two that don't**

`tool_choice` controls whether Claude calls a tool in a Messages API request. Its four types fall into two groups.

| Type | Effect | Forces a call |
| --- | --- | --- |
| `auto` (default) | Claude determines whether to call a tool | No |
| `none` | Tool calls are prevented | No |
| `any` | One of the provided tools must be called | Yes |
| `tool` | The tool that you name must be called | Yes |

The forcing types return a 400 error on models that don't accept forced calls, such as Claude Opus 5.6.